**No Anthropic SDK in the project: how do API spans join my C# trace?**

Through the request headers. Code that builds its own HTTP requests to the Claude API, or uses a client other than the Anthropic C# SDK, has to add the trace context of the currently active OpenTelemetry span to each outgoing request itself. The tool for that is `TraceContextPropagator` and its `Inject` method, where `request` is the outgoing request.

```csharp
using System.Diagnostics;
using OpenTelemetry;
using OpenTelemetry.Context.Propagation;

new TraceContextPropagator().Inject(new PropagationContext(Activity.Current?.Context ?? default, Baggage.Current), request, (carrier, key, value) => carrier.Headers.Add(key, value));
```